**Adding status to a helper-built tool result**

*I let an SDK helper build my `tool_result` block, then add `status` to it for async tools. The Claude Messages API rejects the request with `` `status` and `is_error` cannot be sent together ``. Should I change the status value?*

No, `status` is the field to keep. Print the block before you send it and look for `is_error`. If the helper sets that field for you, the block ends up with both, and that is what triggers this 400 error. Even `is_error: false` triggers it. Stop using the helper for these results and build the `tool_result` block yourself, with `status` and without `is_error`. When the call failed, use `status: "failed"`.